`AnthropicError` sits above `APIError` in the Anthropic TypeScript SDK's class hierarchy: it is the parent class. The SDK throws it when the failure is the SDK's own, such as refusing to send a long non-streaming request. Because the parent is not an instance of its child class, testing for `APIError` does not match an `AnthropicError` thrown this way.

```typescript
const client = new Anthropic();

try {
  await client.messages.create({
    max_tokens: 30000, // above 21,333, not streamed, no timeout set
    messages: [{ role: "user", content: "Hello, Claude" }],
    model: "claude-opus-5-6"
  });
} catch (err) {
  console.log(err instanceof Anthropic.APIError); // false
}
```